Sensitivity label checks are a use of Inference hooks (Claude Enterprise) in which the AI security server allows or denies an uploaded file by its Microsoft Purview sensitivity labels (MIP labels). The **Send file content** setting, which sends the whole file, doesn't need to be on. These decisions rely on file checks, which are in beta. File checks don't cover every upload or every way that content reaches Claude, and they cover less than the hook on conversations does.